Kwame manages software for a publisher that has two Claude organizations, a trial one and the main one. An editor mentions the assistant in a Slack channel and gets "Claude isn't available for organizations with restricted compliance settings." Kwame is about to investigate the editor's own account.

He should look at the workspace instead. In a channel, this Claude Tag message is about the Claude organization that the Slack workspace is paired (connected) to. Kwame checks which organization that is. If the workspace is paired to the wrong one, an Owner in that organization can revoke the pairing so that the workspace can be paired to the right one. Revoking deletes the workspace's Claude data, including its memory, channel configurations, sessions and channel routines, and the deletion can't be undone. If the paired organization is the intended one, no setting lifts the restriction.